`2026-10-21` names a Claude API version, and in the Anthropic Ruby SDK (the `anthropic` gem) its use begins with release 2.0.0. No earlier release of the gem uses it. The pairing comes from the SDK's versioning rule: requests are sent under the API version that was current when the gem's major version was released, so reaching `2026-10-21` means upgrading to major version 2.